**Seeing how much Claude usage each linked customer generates**

When a platform runs Claude for customers whom Anthropic bills directly, it still needs per-customer usage figures. Those figures are available both on screen and through code. Someone working in the Claude Console finds them on the User profiles page, while a back-end job gets them from the Usage and Cost Analytics API (beta) by grouping on `user_profile_id`. Either route shows a customer's usage and the platform's own cost, never what the customer actually pays. These are the two monitoring options for Anthropic's linked billing, which is itself in beta.